**Must I choose between cached results and a live search tool?**

*A colleague says a conversation has to use either search results in the user message or results from a tool, never both. Is that right for the Claude API?*

Your colleague is mistaken about the Messages API. One conversation can contain `search_result` blocks placed directly in a user message and others returned inside a `tool_result`. Claude cites from either, and one answer can cite both: a cached product overview for what the product does, and a tool-fetched pricing page for its plans.

A few limits apply. Citations must be enabled on all search results in the request or on none. Within a `tool_result`, if one block is a `search_result`, every block must be, or you get a validation error. Managed Agents differs: it accepts search results only in tool results, and its `agent.message` events don't include citations.